**Worked Example: A Support Bot Baseline That Is Not Ready to Climb**

Priya wants to raise the answer quality of a Claude-powered support bot with the `/claude-api hillclimb` workflow, which alternates edits with runs of a fixed eval. The figures below are illustrative. Her baseline covers 40 cases at 2 reps each and scores 88 out of a possible 100.

**Reading the worst cases.** She opens five of the lowest scorers and compares the bot's actual output, the judge's reasoning and the expected value. She is checking that the judge graded fairly and that the ground truth is right, because a wrong rubric or expected value would have her fixing a measurement error round after round. All five grades hold up.

**Writing down three numbers.** She computes them at the rep count the baseline really uses:

| Quantity | Definition | Value |
|---|---|---|
| Noise floor | Paired-difference confidence-interval half-width at the current n cases × R reps | 6 points |
| Headroom | Ceiling minus baseline | 12 points |
| Smallest improvement worth acting on | Priya's own threshold | 3 points |

**Interpreting them.** The noise floor is below the headroom, so that comparison passes. It is above her 3-point threshold, however, and a noise floor larger than either value means the loop cannot demonstrate a real in-scope win, regardless of how good her edits are.

**Deciding.** Her options are more reps, more cases or a finer-grained metric. She adds cases, re-runs the baseline and recomputes all three numbers before making her first edit, which avoids learning of the limit after several spent rounds.